The canva-creator skill in Anthropic's small-business plugin recommends generating Canva designs one calendar row at a time. A row's 3 candidate designs fire in parallel, followed by a 30-second pause before the next row begins, and the pattern repeats through the calendar. The example in the skill's gotchas file says this pace finishes at about 12 designs per minute, which it describes as well under Canva's quota.